**Worked example: reworking material that already exists with CoDesign**

Suppose a designer has a PowerPoint deck from an earlier project and a poster already made in CoDesign, a design plugin in the Claude marketplace. The deck needs further editing, and the poster needs to match a brand kit and then become a short loop. Several features described in the plugin's listing apply.

*The deck.* PowerPoint is one of the file types that CoDesign can bring in, along with InDesign, Photoshop and PDF. According to the listing, such files stay editable, so the deck remains open to changes after it is brought in.

*The brand kit.* The poster is an existing CoDesign design, which is the case that the plugin's brand skill covers. That skill applies a brand kit or brand style to an existing CoDesign / CE.SDK design as a rules-governed restyle, described as "recolor + refont + logo + treatment by role". Had the designer wanted a free-form change of style, brand would have been the wrong skill, because its description excludes that.

*The loop.* With the poster restyled, the designer writes "make a loop of this". That phrase is among the triggers for the animate skill, which is used when an existing CoDesign design should move. Writing "animate this", "make it move" or "motion version" would also match its description, as would "turn this post/poster/carousel into a video".

*Hand corrections.* If something in the deck or the poster still needs adjusting, the designer can do it directly. The listing says every design opens in a built-in editor meant for manual fixes.